**My plan: count a Claude Academy course as finished whenever `completed_at` has a value. Any holes in that?**

It undercounts. In an Admin API enrollment, `status.completed_at` can be `null` on a finished course when the completion date isn't known, and the field doesn't exist on any status other than `completed`. Test `status.type` instead:

```python
status = enrollment["status"]
finished = status["type"] == "completed"
finished_on = status["completed_at"] if finished else None  # may still be None
```

`completed` is final, so a member who reaches it stays there. Comparing against `completed` also handles future values correctly: Anthropic can add statuses, and one that your code doesn't recognize should be treated as not completed. Use the date for display, and allow for it being absent.